**Code review: a Python map of Claude Opus model IDs**

A pull request adds a lookup from display names to Claude API model IDs:

```python
OPUS_IDS = {
    "Claude Opus 5.6": "claude-opus-5.6",
    "Claude Opus 5.5": "claude-opus-5-5",
    "Claude Opus 5": "claude-opus-5-0",
    "Claude Opus 4.8": "claude-opus-4.8",
}
```

**Reviewer comments**

Three of these four values are wrong, and incorrect model IDs cause API errors. Aliases, the short IDs for current Claude models, put a hyphen where the version name has a dot. Claude Opus 5.6 is therefore `claude-opus-5-6`, and Claude Opus 4.8 is `claude-opus-4-8`.

The Claude Opus 5 entry has a different mistake. A whole-number version takes no minor suffix, so the alias is `claude-opus-5`, in the same style as `claude-sonnet-5`, `claude-fable-5` and `claude-mythos-5`.

The map also omits two current 4-series models, Claude Opus 4.7 and Claude Opus 4.6. This version covers the whole family:

```python
OPUS_IDS = {
    "Claude Opus 5.6": "claude-opus-5-6",
    "Claude Opus 5.5": "claude-opus-5-5",
    "Claude Opus 5": "claude-opus-5",
    "Claude Opus 4.8": "claude-opus-4-8",
    "Claude Opus 4.7": "claude-opus-4-7",
    "Claude Opus 4.6": "claude-opus-4-6",
}
```

Please keep these as literal strings. Knowing the pattern helps to spot typos, but IDs should be copied exactly and never constructed. A separate limits entry per model is unnecessary for this map, because all six Opus models are Active with a 1M-token context window and 128K max output tokens.